A general counsel at a mid-sized company gets a question from the finance director: what paperwork do we actually have with this supplier? The answer is scattered across a contract system, a sales database, old email threads, shared folders and chat channels. The vendor-check skill was built for this question. It is part of the Legal Productivity Plugin in Anthropic's GitHub repository anthropics/knowledge-work-plugins, a plugin for in-house legal teams designed mainly for Cowork that also works in Claude Code. The skill checks the status of existing agreements with a vendor across connected systems: CLM (Contract Lifecycle Management), CRM, email, document storage and chat. It returns a consolidated view of the legal relationship, together with a gap analysis and a list of upcoming deadlines.